**Which Claude API call tells me what organization my key belongs to?**

Send a `GET` request to `/v1/organizations/me`. The Claude API's Organization reference names this endpoint Get Current Organization, and it retrieves information about the organization associated with the API key that authenticated the request. The path ends in `me` and contains no organization ID, since the organization it describes is the one tied to the authenticated key.

```
GET /v1/organizations/me
```